Keep the archive of the release that you installed when you run self-hosted Claude Managed Agents on Kubernetes, because settings changes are applied from it. Picking up a newer archive risks moving your servers and database to a new version with no pre-upgrade backup: when neither `image.tag` nor `image.reference` is set, the chart brings its own release's image. A second risk is losing configuration, as Helm can discard values files and `--set` values that you fail to pass again. Supply all of them, and from the archive's top directory run:

```bash
helm upgrade cma-server kubernetes/server/chart --namespace cma-server --wait
```